**Q: Kubernetes install of self-hosted Claude Managed Agents. How do I hand the server its token signing key?**

Store the key as a Kubernetes secret and point the server chart at it. The key is the `agent-identity/signing-key.pem` file used by agent identity, the feature that signs a short-lived JSON Web Token naming each agent for its MCP calls. Create the secret in the `cma-server` namespace:

```bash
kubectl -n cma-server create secret generic cma-agent-identity --from-file=agent-identity/signing-key.pem
```

Next, open the server chart's values file and set `server.agentIdentity.secretName` to `cma-agent-identity`, matching the secret's name. This delivers the key only. You still add the `agent_identity` section to the server's settings file and follow the regular procedure for applying a change to that file.